`extra_presentation_tools` and `extra_delegates` append a deployment's extensions to `MerchantAgent`, the class in `merchant_agent_runtime` that runs the merchant agent of Anthropic's `commerce-agents` repository on the Messages API. The agent also exposes its memory: `agent.memory` is its `MemoryRuntime`. A portal that has memory routes of its own performs its reads and deletes through `agent.memory.store`.